**Where do IRR and the multiples go in an alts-brief document? I don't see them in the position table.**

Look for a second table. In Anthropic's Claude for Financial Advisors plugin, the alts-brief skill gives performance metrics their own table so that the position table doesn't widen past readability. It has one row per fund and a column each for IRR, TVPI, DPI and RVPI. A line above it says that these are the platform's own computed figures, as of the report date, and whether they are net or gross.

If no fund has any of the four, the table is left out. Each fund's line under the position table then names all four metrics with a missing-data marker ("not available" or "— pending [source]") and the platform's reason.